**Do site lists need to be set up again for browsing in Claude Desktop?**

An organization that already decided which sites are allowed or blocked for the Claude in Chrome extension doesn't have to repeat that work for Claude Desktop. The Browser pane in Desktop's Code tab, where users and Claude open external sites, picks up those lists automatically. Both products follow one set of rules: the site allowlist and blocklist controls that belong to the Claude in Chrome admin controls.